**First day with Managed Agents. What is the side panel in the session viewer, and can it tell me how close I am to my budget?**

That panel is the Inspector. It sits in the Claude Console's session viewer for Claude Managed Agents (beta), can be resized, and holds five tabs: Session, Events, Tools, Resources and Threads.

For your budget question, open the Session tab. Besides the session's details and metadata, it tracks cumulative cost over time. When the session has a budget, which is a spend cap on that session, the tab also shows spend against it. That comparison appears only if a budget is set.